Cancelling a Claude subscription or deleting a Claude account does not bring back money spent on extra credits. A refund can be requested when local law grants a right to one for credits that are still unused, or when fraud is involved, and such requests go through the "Claude Refund Request" option in Claude's support messenger. This non-refundable rule covers usage credit purchases on paid Claude plans.